**Q: I put our gateway key in `ANTHROPIC_API_KEY`, so Claude Code must be using it. Why does `/status` say `Unused API key`?**

Having the variable set doesn't guarantee that the session uses it. The `Unused API key` line on the **Status** tab is Claude Code reporting that the key stored in `ANTHROPIC_API_KEY` is not the one authenticating this session.

Since that key is your credential for the LLM gateway, the proxy your organization runs in front of the model provider, you want it in use. Open `/config` and switch on the **Use custom API key** option. That fix applies when the key in the variable is your gateway key. Afterward, sending a prompt and getting a normal reply without an error confirms that the gateway connection works.